An organization's LLM gateway, the proxy that carries Claude Code's model requests, may look for the credential in `x-api-key` or in `Authorization`. When the credential is fetched by a command, you don't have to know which of the two it checks, because Claude Code fills both with the same value. This holds for credentials supplied through the `apiKeyHelper` settings key.